How high can the quality dial go when the model answers without reasoning first? A developer building an ad-copy tool for small shops asks this while designing a dropdown of effort levels. The tool can call Claude Opus 5, Claude Sonnet 5.5 or Claude Haiku 5.5, always with thinking off.

On those three models, `high` is the top value that `output_config.effort` can take while thinking is off. A Claude API request that pairs thinking off with `xhigh` or `max` gets a 400 `invalid_request_error`. The highest valid setup on Claude Opus 5 looks like this:

```json
{
  "model": "claude-opus-5",
  "thinking": {"type": "disabled"},
  "output_config": {"effort": "high"}
}
```

Claude Haiku 5.5 also takes `"disabled"`, while Claude Sonnet 5.5 takes `"between_tools"`. The dropdown should stop at `high`, unless choosing `xhigh` or `max` also switches the request to adaptive thinking.